**I belong to the right organization, so why does Claude Tag say I don't?**

*My work Claude account is definitely in the organization our Slack workspace is paired with. I still get "This workspace is connected to a different Claude organization" after selecting Connect Claude account. I assumed it would pick my work account automatically.*

It doesn't choose an account for you. The **Connect Claude account** flow in Claude Tag takes whichever Claude account your browser is already signed in to. If that happens to be an account from another organization, Claude sees a mismatch and refuses, even though you also own an account that would work. Sign out at claude.ai, select **Connect Claude account** again, and sign in with the work account.